Handling only the successes in a finished Claude batch silently drops every request that errored, was canceled or expired. Each outcome needs its own branch: expired requests get resubmitted, and errors of type `"invalid_request_error"` call for a corrected request first. In the Anthropic Go SDK's Message Batches API, the branches are cases of a type switch on `result.Result.AsAny()`.

```go
switch r := result.Result.AsAny().(type) {
case anthropic.MessageBatchSucceededResult:
    done = append(done, result.CustomID)
case anthropic.MessageBatchErroredResult:
    if r.Error.Error.Type == "invalid_request_error" {
        needsFix = append(needsFix, result.CustomID)
    }
    fmt.Println(result.CustomID, r.Error.Error.Message)
case anthropic.MessageBatchCanceledResult:
    canceled = append(canceled, result.CustomID)
case anthropic.MessageBatchExpiredResult:
    resubmit = append(resubmit, result.CustomID)
}
```